An MCP (Model Context Protocol) client that hits an error should still release its server. The recommended practice has two halves: the connection stays open while the client needs the server, and it is always closed in the end, with a `finally` block being one way to guarantee that. The Python MCP tutorial client applies this in `main`, where the `finally` block ensures that the connection closes and the server subprocess shuts down even after a failure. The method called there is `cleanup`:

```python
async def cleanup(self):
    """Clean up resources"""
    await self.exit_stack.aclose()
```